**I've got a few grainy scans of old family pictures. Is there anything for Claude that can fix up photos like that?**

Image Enhancer, a plugin listed in the Claude marketplace, is aimed at that kind of picture. It sharpens and restores a photo that is blurry, noisy or old. According to its listing, the result has cleaner detail, less grain and restored faces, and it comes out at a higher resolution. One condition matters for your scans: the plugin is described as working on a photo from your MegaScenes library, so that library is where it takes the image from. The improvements in detail, grain, faces and resolution are the listing's own claims about what Image Enhancer produces.